**Design note: measuring model quality with metrics and with Claude as grader**

This note draws on the Claude Cookbook guide "Retrieval augmented generation" (July 2, 2024) and the Claude documentation that it used as a knowledge base.

**Quantitative metrics.** For a sentiment analysis model, that documentation called for numbers such as F1 score. Targets were to be specific and grounded in industry benchmarks and prior experiments.

**Model-based grading.** Claude can also grade the output of a large language model (LLM). The documented approach had three parts: hand Claude the output to be graded, supply a detailed rubric as the evaluation criteria, and ask Claude to check the output against the rubric to decide whether it is correct.

**What grading looked like in practice.** The guide's own end-to-end evaluation used a model grader with a reference answer as its standard. Claude 3.5 Sonnet judged answers written by Claude 3 Haiku, and it accepted any answer that kept the substance of the reference. On the sentiment analysis question, the generated answer listed extra metrics such as response time and percentage of non-toxic outputs, and it still passed because nothing critical was omitted or contradicted.

**A failure mode to plan for.** The judge's verdicts were written in XML, and parsing did not always succeed. The recorded run sometimes logged a message like the one below and then carried on with the following question:

```
ERROR:root:XML parsing error: mismatched tag: line 9, column 2
```